# The message stream of the Claude Agent SDK

The Claude Agent SDK, available for Python and TypeScript, embeds Claude Code's agent loop in an application. In that loop Claude evaluates a prompt, calls tools, reads the results and repeats until the task is done. The application observes this work as a stream of messages, and the type of each message identifies the stage of the loop that produced it. Five core types cover the whole lifecycle: `SystemMessage`, `AssistantMessage`, `UserMessage`, `StreamEvent` and `ResultMessage`.

`SystemMessage` reports events in the life of the session. Its `subtype` field names the event:

| Subtype | Meaning |
| :- | :- |
| `"init"` | Session metadata for the run |
| `"compact_boundary"` | Fires after compaction |
| `"informational"` | A plain-text status banner from the loop |
| `"worker_shutting_down"` | The host is exiting, or Remote Control disconnected |

The TypeScript SDK models the last three as separate types in the `SDKMessage` union, not as subtypes of `SDKSystemMessage`.

`AssistantMessage` carries Claude's output one content block at a time. A content block is a single unit of a response, such as a piece of text or a tool call. A response with a text block and two tool calls therefore arrives as three messages, all with the same message ID. The closing text-only response is delivered the same way.

`UserMessage` holds what travels toward Claude. Despite its name, it is emitted after each tool execution with the tool result content, and also for any user input streamed in while the loop is running.

The remaining two types are `StreamEvent`, which appears only when partial messages are enabled, and `ResultMessage`, which marks the end of the loop.